Planning a US Data Zone deployment of Claude on Microsoft Foundry rules out any model that lacks Azure hosting, and so does a plan to run inference on Azure infrastructure. One such model is offered solely as Hosted on Anthropic and also carries a data retention requirement that you should review ahead of deployment. That model is Claude Opus 5.6, with the model ID `claude-opus-5-6`.